Users on paid plans gained a way to attach a remote MCP server to their claude.ai account from the command line, starting the process inside Claude Code in the terminal. The server becomes a connector on the account. This capability was announced on Dec 3, 2026, in the claude.com changelog, in an entry titled "Add connectors from your terminal."